Self-asserted client registration commonly exposes authorization servers to redirect URI manipulation attacks. When an MCP (Model Context Protocol) client instead publishes its redirect URIs in a JSON document at the HTTPS URL that identifies it, HTTPS cryptographically ties those URIs to the client's identity, so a server can treat them as client-controlled. Impersonation through localhost URLs remains possible, because the document by itself does not stop it. SEP-991, created 2025-07-07 and now a Final historical record, calls this benefit of Client ID Metadata Documents redirect URI attestation.